Floor plans come back from a real-estate assistant's lookup tool as long blocks of data, so its developer marked that spot in the conversation for reuse. Yet when a buyer asks a follow-up question, the plan is processed afresh.

The marker is a prompt caching breakpoint on the `tool_result`, and the model is Claude Haiku 4.5 on the Claude API, which by default keeps only the thinking of the turn in progress. The buyer's question is a user message that isn't a tool result, so it removes two thinking blocks (Claude's reasoning): the one before the tool call and the one before the text answer. The earliest block sat ahead of the `tool_result`, so the cache misses from that point and the breakpoint can't prevent it.

Either change the default with thinking block clearing or use a model such as Claude Sonnet 5.6, which keeps thinking from all earlier turns.